Late one evening, a ceramics studio's developer added a right-click method to the driver for her kiln-scheduling agent, meaning to enable it later. She assumed that a new action stays dormant, or at least triggers a built-in prompt before it runs.

Neither assumption holds for the computer toolset, in beta in the Claude Python and TypeScript SDKs. Each computer tool that a driver implements is on by default, so `right_click` is live as soon as the method exists. The SDK also has no prompt of its own and never asks a person anything.

Approval comes only from the `confirm` callable that the developer passes to the driver. The SDK runs each call that `confirm` approves. Where no `confirm` was passed, it runs all calls, and that includes every click. To review right-clicks, she must write a `confirm` that asks about `right_click`.